Kwame runs a nightly job on a server that nobody watches, so a permission question has no one to answer it. He also wants a script to check his team's plugin and parse the result.

Claude Code 2.1.259 added an option for each need. For unattended headless hosts there is:

```
--permission-prompts none
```

With it, anything that would prompt is denied automatically. The active permission mode, including auto mode, keeps deciding, so the flag only settles the cases that would have raised a prompt.

For the plugin check, the release added `--json` to the validation command:

```bash
claude plugin validate --json
```

The flag produces a machine-readable validation report that Kwame's script can parse.